# Two colleagues on web fetch in Managed Agents

Priya had used the web fetch tool, which retrieves full webpage and PDF content for Claude, only through the Messages API. She asked Tom about her first Managed Agents agent.

**Priya:** I added the agent toolset. Where do I switch on fetching?

**Tom:** You already have it. In Managed Agents, web fetch belongs to the agent toolset and is on by default as soon as the toolset is added.

**Priya:** Then I'd like to cap the fetch count with `max_uses`, as I do in Messages API requests.

**Tom:** That setting isn't available in Managed Agents. Neither is `citations` or `cache_control`.

**Priya:** What can I control?

**Tom:** The toolset has a `web_fetch` entry. Domain lists go there, and so does `max_content_tokens`. The domains can't include paths, so you list a site and not a folder on it.

**Priya:** Is `max_content_tokens` worth setting?

**Tom:** Yes, because fetched content is paid for as tokens and sizes differ a lot. A typical 10 kB webpage comes to roughly 2,500 tokens. A large 100 kB documentation page is roughly 25,000. A 500 kB research paper PDF is roughly 125,000, the same as about fifty ordinary pages. The parameter is there to guard against pulling in oversized content by accident.

**Priya:** What number should I use?

**Tom:** Choose it from your use case and budget. Look at the size of the pages your agent needs to read and at how many tokens you are willing to spend on them.